# Glossary of browser toolset safety terms

These terms describe the browser toolset class, a beta feature of the Python and TypeScript SDKs on Claude Platform. Together they cover the six steps to take before a driver runs against anything but a throwaway browser.

**Driver.** The code you supply to operate the browser. The SDK sends it each call that passes your checks.

**URL policy.** A function passed as `url_policy` in Python or `urlPolicy` in TypeScript. The SDK calls it ahead of the driver's `navigate` with a `BetaURLContext` and the URL as Claude wrote it. It approves by returning nothing. It should refuse every URL the task doesn't need. The policy is no network control: its view is limited to the URL in a `navigate` call, and `"back"`, `"forward"`, and `"reload"` never reach it. The SDK applies this step.

**`ToolError`.** The error that a policy raises (Python) or throws (TypeScript) to refuse a URL. `navigate` is skipped, and the message goes to Claude.

**Upload and download confinement.** Limiting file transfers, or leaving uploads off. The SDK applies this step through a policy you pass.

**`confirm`.** The callable that gates consequential members, meaning browser actions that carry consequences. It is the third step that the SDK applies.

**Request interception.** Checking each browser request inside the driver, with the same rules as the URL policy. It belongs to your driver.

**Egress policy.** Outbound network rules on the container, which block what the driver can't see. It belongs to your deployment.

**Host isolation.** Running the browser host in a dedicated container or VM for each session. This too is your deployment's work, and the SDK doesn't do it.